The "retention overrides" 503 on the Compliance API local session retrieve and messages endpoints says the index cannot currently evaluate retention overrides `for this session`. The fix is to skip that session ID and continue with the rest of the export. Retry the skipped session on a later run, and begin its messages walk without the `page` parameter at that point, because messages cursors expire 24 hours after the walk's first page.